Priya runs the platform team at a logistics company. Her engineers already watch their services in a tracing backend, and she wants spans from the company's Claude workspaces to land in the same collector.

The Claude API has telemetry destinations for this. A telemetry destination is an OTLP/HTTP endpoint registered for the organization, together with the request headers sent on each delivery, what the exported spans contain, and which workspaces it covers. Priya creates one by sending a POST request with a JSON body to this URL:

```
POST https://api.anthropic.com/v1/organizations/telemetry_destinations
```

The destination belongs to the organization and starts in state `enabled`. An organization can have at most 10 destinations, and disabled ones count toward that limit. Once registered, the destination receives spans from every workspace it covers.